**Everything we run is on Google Cloud. A coworker says new models like Claude Fable 5.2 only ship on Anthropic's own API at first. True?**

That wasn't the case for this model. At its launch on November 9, 2026, Claude Fable 5.2 (`claude-fable-5-2`) was available through both Google Cloud offerings: Claude Models on Google Cloud (Anthropic managed) and Claude Models on Google Cloud (Google managed). The complete launch list had six platforms:

- Claude API
- Amazon Bedrock (`bedrock-runtime`)
- Claude Platform on AWS
- Claude Models on Google Cloud (Anthropic managed)
- Claude Models on Google Cloud (Google managed)
- Claude in Microsoft Foundry

That list was given for Claude Fable 5.2 specifically. Claude Mythos 5.2, released the same day, was limited to organizations verified through Anthropic's verification programs.